CMEK, short for customer-managed encryption keys, applies to Security posture attestations in claude.ai as follows. The comment, which is the written answer saved with an attestation, is stored encrypted with the organization's key. The fields, such as the control, the value and the attesting account, are stored but are not encrypted with that key. Timing matters as well: the key might not take effect as soon as it is set up, and any comment saved before it takes effect stays under Anthropic's key.